To tell Claude what a skill is and when to use it, Anthropic's example instruction file puts that information in a `description` field at the top, alongside `name` and `license`, with `---` lines above and below the block:

```markdown
---
name: internal-comms
description: A set of resources to help me write all kinds of internal communications, using the formats that my company likes to use. Claude should use this skill whenever asked to write some sort of internal communications (status reports, leadership updates, 3P updates, company newsletters, FAQs, incident reports, project updates, etc.).
license: Complete terms in LICENSE.txt
---
```

After the header come the Markdown sections "When to use this skill", "How to use this skill" and "Keywords". The file is the SKILL.md of internal-comms, the example shown on Anthropic's Agent Skills page.